A freelancer has inherited a real estate listing agent built on Claude Managed Agents (beta). He wants an automated security check today, but his laptop has an old Claude Code install and no command-line tooling set up for the client's workspace.

The check is a command in the Claude API skill that ships with Claude Code. Two steps come before running it. First, update Claude Code. Second, set up the `ant` CLI for the workspace that the agent belongs to, which here is the client's. Then he runs:

```text
/claude-api managed-agents-secure
```

The command examines the agent, its environments and its vaults, and reports the settings to change with their recommended values. It modifies nothing.